An advisor does not need a new prospect's documents to begin intake in Claude for Financial Advisors. Naming the prospect with nothing attached is an ordinary way to start, since Step 1 is a search of the connected tools; starting with the files in hand works too. The skill that behaves this way in the Claude Cowork plugin is called prospect-intake.